**Pairing session: two C# developers and a wave of 429s**

**Ines:** Our summarizer calls the Claude Messages API and keeps getting 429 errors. I cut `MaxTokens` in half to free up output capacity.

**Tobias:** That setting reserves nothing. The output tokens per minute limit, OTPM, runs in real time and counts only what the model generates, so a high value has no rate limit cost. It is the same parameter that the API calls `max_tokens`. Go spells it `MaxTokens` as we do, and Java and PHP use `maxTokens`.

**Ines:** I thought something was estimated up front.

**Tobias:** Input is. ITPM, input tokens per minute, gets estimated at the start of a request and adjusted during it to the real count.

**Ines:** How do I know which limit we hit?

**Tobias:** Read the error. Each model class has three rate limits: requests per minute, ITPM, and OTPM. Crossing any one gives a 429 that describes which was exceeded.

**Ines:** Could I alternate `InferenceGeo` between `"us"` and `"global"` to get double the room?

**Tobias:** No. Every `inference_geo` value draws on the same rate limit pool. That holds in each SDK, including Java and PHP, where it is `inferenceGeo`.

**Ines:** Then I will retry right away.

**Tobias:** Check for a `retry-after` header first. When it is there, wait that many seconds.

**Ines:** And if I move the whole job from Claude Sonnet 5 to Claude Haiku 5.5 tonight?

**Tobias:** Move it in stages. A sharp rise in usage can cause a 429 through a ramp limit, which caps how fast token usage on a model can grow. Each model has its own ramp limit, so heavy traffic should shift gradually.